**Retention period of `memver_...` records**

A `memver_...` record, or memory version, is the immutable snapshot that Claude Managed Agents writes on each change to a memory in a memory store (beta). It is kept for 30 days, counted from when it was written, and past versions might be deleted once that period ends. The recent versions of a live memory are exempt and always kept. Developers who need a longer history export the versions through the API.